# Decision guide: which List Memory Versions request fits your platform

The beta List Memory Versions endpoint returns the history of changes in a memory store. It can be called on the Claude API, on Claude Platform on AWS and on Google Cloud (Anthropic managed). Choose the request form by where your workload calls Claude.

**What stays fixed.** All three documented forms send `anthropic-version: 2026-10-21` and `anthropic-beta: agent-memory-2026-07-22`, and all three URLs end in `/v1/memory_stores/$MEMORY_STORE_ID/memory_versions`.

**If you call the Claude API directly,** the host is `api.anthropic.com` and your API key serves as the bearer token:

```bash
curl https://api.anthropic.com/v1/memory_stores/$MEMORY_STORE_ID/memory_versions \
    -H 'anthropic-version: 2026-10-21' \
    -H 'anthropic-beta: agent-memory-2026-07-22' \
    -H "Authorization: Bearer $ANTHROPIC_API_KEY"
```

**If you use Claude Platform on AWS,** the region is part of the host name:

```
https://aws-external-anthropic.$AWS_REGION.api.aws/v1/memory_stores/$MEMORY_STORE_ID/memory_versions
```

The request is signed with AWS SigV4 credentials, and the workspace travels in a header, `anthropic-workspace-id: $ANTHROPIC_AWS_WORKSPACE_ID`.

**If you use Google Cloud (Anthropic managed),** the project and the workspace ID both sit in the URL path:

```
https://claude.googleapis.com/v1/projects/$ANTHROPIC_GOOGLE_CLOUD_PROJECT/locations/global/workspaces/$ANTHROPIC_GOOGLE_CLOUD_WORKSPACE_ID/invoke/v1/memory_stores/$MEMORY_STORE_ID/memory_versions
```

Authentication is again a bearer token, but the token is a Google Cloud application-default access token: `-H "Authorization: Bearer $(gcloud auth application-default print-access-token)"`.

| Platform | Credential | Where the workspace goes |
|---|---|---|
| Claude API | API key as bearer token | Not named in the request above |
| Claude Platform on AWS | SigV4 signature | `anthropic-workspace-id` header |
| Google Cloud (Anthropic managed) | `gcloud` access token as bearer token | URL path |